Preparing a board packet, reconciling a month-end close and building a pitch book are the projects that Anthropic's financial industry guide gives as examples of multi-step work spanning files and apps. The product it matches to them is a desktop application that reads and writes local documents and calls connected services, among them Gmail, Google Drive, Asana and Box. Its name is Claude Cowork.